**`Subsystem sftp` options and Claude Desktop SSH sessions**

`Subsystem sftp` options on an SSH server, such as `-R` for read-only access, are bypassed by file access that happens outside the server's SFTP service. Claude Desktop SSH sessions include such access: Claude Code reads and edits files directly on the remote machine, and some files that Desktop reads, saves, and transfers don't go through the service either. Setting `-R` therefore doesn't make the machine's files read-only for the session.